Toggl Time Tracker, the Claude marketplace plugin for tracking time and pulling reports from Toggl Track, carries the developer tier "Verified". According to the marketplace's explanation of the tier, Verified plugins come from developers whose identity Anthropic has verified. The label describes a check on who the developer is.